**Evidence that Claude Opus 5.5 checks inherited thinking**

Whether Claude Opus 5.5 verifies history for reasoning it did not write was observed on 2026-10-14. A Claude Sonnet 5.5 or Claude Haiku 5.5 `thinking` block was sent to it with the conversation intact, and it was accepted with an empty result, `[]`. With the first user message changed, the block did not survive. The Claude API's preserved-thinking check dropped it under the label `prefix_binding_mismatch`.